`delivery_health.traces.last_error` describes the most recent failed delivery to an Anthropic telemetry destination and is readable through the Anthropic Terraform provider's `anthropic_beta_telemetry_destinations` data source. Example messages are `temporary DNS failure`, `TLS failure`, `timeout`, `connection failure`, `invalid address`, `HTTP error (status 503)` and `redirect (status 301)`. The `invalid address` message covers two cases: a hostname that doesn't exist and an address that isn't publicly routable.